Picture a client process that dies halfway through a custom tool call in Claude Managed Agents, where a custom tool is one that your application executes and not Anthropic. The interrupted call is not dropped: the tool is run another time, possibly after it already did part of its work. Making tools safe to repeat is the requirement that follows. This rerun behavior belongs to the SDK's session tool runner, offered in Python, TypeScript and Go.